To decide which homemade Claude helpers to retire, a developer at a greeting-card company writes a rule: drop anything unused for a quarter. The usage feed returns few hits for helpers that writers swear they use in chat daily, and the names are unreadable.

The company's Claude Enterprise organization uses customer-managed encryption keys (CMEK), its own key for Claude data, and that changes admin analytics for skills and connectors:

- Usage in chat isn't included, and neither is chat in the unified Claude experience, which brings chat and Cowork together.
- Names of custom connectors are hidden.
- Names of custom skills and custom plugins are replaced with a placeholder.

Switching views won't help, because the changes apply both in the claude.ai analytics dashboard and through the Claude Enterprise Analytics API. The developer shelves the rule and asks the writers directly.